**Q: We call Claude through a cloud provider rather than directly. Are multiple tool calls per response available there, or still in beta?**

Parallel tool use, where Claude returns several `tool_use` blocks in one assistant turn, has stable status on each of these platforms:

- Claude API
- Amazon Bedrock
- Amazon Bedrock (bedrock-runtime)
- Claude Platform on AWS
- Claude Models on Google Cloud (Anthropic managed)
- Claude Models on Google Cloud (Google managed)
- Microsoft Foundry

If your provider is on that list, you are working with a stable feature and not a beta one. Both Google Cloud variants are covered, whether Anthropic or Google manages the models, and on the AWS side the coverage includes both Bedrock entries as well as Claude Platform on AWS.